Starting a Zoom meeting as host from a macOS Meeting SDK app calls for two items from the backend. One is a signature that is role-aware, and the other is the host token, called `ZAK`. With those delivered, the app runs the start using the host token. The Zoom plugin for Claude, kept under `partner-built/zoom-plugin` in anthropics/knowledge-work-plugins, sets out these steps as the start (host) flow of its macOS Join/Start Pattern.